**With a CA that setup created** names the branch of the Claude Enterprise MCP tunnel domain or ID correction for installs whose certificate authority (CA) came from the setup component. The CA needs room under the tunnel maximums and a setup token on the correct tunnel. If an Owner (Owner or Primary Owner) finds two other unrevoked CAs under **Certificates**, revoke an unused certificate on that tunnel, then ask for the token. Research preview tunnels need release 3.0.0 or later.